A private equity partner wants to know which holdings could be sold and what each sale might return, and today an associate builds that answer in spreadsheets. Claude, connected to the firm's Databricks workspace, can take the question directly: "Which portfolio companies are ready for exit? Show valuation ranges and expected returns based on current market multiples."

In Claude Academy's example firm, Claude might use Genie, the Databricks interface that turns plain English into SQL, to find companies held more than three years and to pull market comparables. It might call the firm's own Unity Catalog functions, `calculate_normalized_ebitda()` and `compute_portfolio_irr()`. The reply might be a summary of exit-ready companies with internal rate of return (IRR), money on invested capital (MOIC), and valuation ranges based on current market multiples.